**`CLAUDE_CODE_TMPDIR`**

`CLAUDE_CODE_TMPDIR` is an environment variable for Claude Code that overrides the temp directory used for internal temp files. It arrived in Claude Code 2.1.5, released on January 12, 2026, and was described as useful for environments with custom temp directory requirements. Running `claude --version` prints the installed version, which shows whether a given installation is at 2.1.5 or later.

```
CLAUDE_CODE_TMPDIR
```